**Q: To screen Claude tiers on projected low-effort cost I need low-effort token data. Must I buy new runs for that?**

Usually not. The round-0 diagnostic, which precedes the model × effort grid, runs one or two cheap cells on the old model at a different effort, and those normally supply the low-effort billing texture (token-usage profile) that the cost-plausibility screen multiplies by each tier's prices.

If all you hold is the baseline's texture at its own effort, discount it by the effort ratio measured in round 0 before applying the bar. Left unmatched, the profile overstates a low-effort cell by roughly that ratio. At the screen, that overstatement pushes toward excluding a tier, and a wrong exclusion is the silent kind of error.